# Feasibility memo: a live leaderboard for Claude Academy courses

**Proposal.** A wall display ranks employees by quiz score and study hours in Claude Academy courses. It would refresh continuously by sending many parallel requests to the Admin API endpoint `GET /v1/organizations/academy/enrollments`, which lists enrollments (records of members' courses).

**Finding 1: the ranking data isn't there.** An enrollment carries no scores, no quiz attempts, no time spent and no progress through lessons. The `updated_at` timestamp can't stand in for activity, because going through lessons leaves it unchanged unless the status changes. A display could instead count members by `status.type`, such as `in_progress` or `completed`.

**Finding 2: parallel polling runs into limits.** The endpoint has its own limit besides the rate limit of the Admin API, and an organization that sends too many requests gets a 429. The client should send a single request at a time, and after a 429 it should wait the number of seconds in the `retry-after` header before trying again. Errors follow the standard Claude API error format.

**Finding 3: not every organization has access.** The endpoint works only for Claude Enterprise organizations. A key from another organization type produces 400 `this endpoint is not supported for this organization type`, which is fixed by using a key from a Claude Enterprise organization. For an organization with HIPAA readiness enabled, the endpoint is unavailable: it returns 404, and nothing resolves that error.

**Recommendation.** Drop the score and hours ranking. Confirm that the organization is eligible, then build a display of course statuses fed by sequential requests.